**Anatomy of a hookify rule: `warn-sensitive-files`**

Hookify is a plugin in Anthropic's GitHub repository anthropics/claude-plugins-official. It lets people create custom hooks that prevent unwanted behaviors without editing complex `hooks.json` files. A rule is a lightweight markdown file that defines a pattern to watch for and a message to show when the pattern matches. Among the plugin's examples is `plugins/hookify/examples/sensitive-files-warning.local.md`, which holds a rule called `warn-sensitive-files`. Its job is to display a warning when someone edits a file that may contain sensitive data.

The complete file reads:

```markdown
---
name: warn-sensitive-files
enabled: true
event: file
action: warn
conditions:
  - field: file_path
    operator: regex_match
    pattern: \.env$|\.env\.|credentials|secrets
---

🔐 **Sensitive file detected**

You're editing a file that may contain sensitive data:
- Ensure credentials are not hardcoded
- Use environment variables for secrets
- Verify this file is in .gitignore
- Consider using a secrets manager
```

Two parts make up the file. The block between the `---` lines is YAML frontmatter, the structured settings at the top of a markdown document. Here it carries five fields: `name` identifies the rule, `enabled: true` switches it on, `event: file` ties it to file events, `action: warn` makes the response a warning, and `conditions` lists what has to match.

Everything below the frontmatter is the message that appears when the rule matches. Under the heading "Sensitive file detected", it tells the reader that the file being edited may hold sensitive data, then offers four recommendations. Credentials should not be hardcoded, secrets belong in environment variables, the file's presence in .gitignore should be verified, and a secrets manager is worth considering.